**Q: I'm new to Claude Code's OpenTelemetry export. Apart from cost, can it tell me which tools get used, which ones fail, and where things are slow?**

Yes, through the event data, which describes each Claude Code interaction in detail. Analyze the tool result events to find:

* which tools are used most often
* how often each tool succeeds
* how long tools take to execute on average
* what error patterns each type of tool shows

For slowness, track two timings: API request durations and tool execution times. Together they help you identify performance bottlenecks.

Events travel over the logs/events protocol, so turn on telemetry and a logs exporter, alongside your OTLP protocol and endpoint settings:

```bash
export CLAUDE_CODE_ENABLE_TELEMETRY=1
export OTEL_LOGS_EXPORTER=otlp
```